**Semantic search and its blind spot in RAG pipelines**

Semantic search is the retrieval method in a RAG (retrieval-augmented generation) pipeline that uses embeddings to find content related in meaning to a question. It focuses on conceptual similarity rather than exact term matching. For that reason, Claude Academy's course "Building with the Claude API" points out that semantic search by itself does not always return the best results. A passage can be close in meaning to the query and still lack the exact term that the user typed, so exact term matches can be missed.